**Asking Claude to pick up a cut-off answer**

An answer from the Claude Messages API that ran out of its output allowance can be extended with follow-up requests. Each follow-up carries the user's first prompt, an assistant message holding all text gathered so far, and a short user instruction to carry on. In Python, the rebuilt list looks like this:

```python
messages = [
    {"role": "user", "content": prompt},
    {"role": "assistant", "content": full_response},
    {"role": "user", "content": "Please continue from where you left off."},
]
```

Cap the repeats, for example with `max_attempts=3`, and send another round only while `response.stop_reason` equals `"max_tokens"`. If Resumable Messages (beta) are enabled, use their resume procedure, because this approach can drop text there.